`ExpiresInSeconds` takes its value through `anthropic.Int` when a Go program uploads an expiring file to the Claude Files API. In this Anthropic Go SDK example (1.65.0 or later, no beta header), the PDF expires 86,400 seconds after upload. The returned metadata exposes the file ID as `temporary.ID` and the expiry time as `temporary.ExpiresAt`.

```go
report, err := os.Open("report.pdf")
if err != nil {
    log.Fatal(err)
}
defer report.Close()

temporary, err := client.Files.Upload(ctx, anthropic.FileUploadParams{
    File:             anthropic.File(report, "report.pdf", "application/pdf"),
    ExpiresInSeconds: anthropic.Int(86400),
})
if err != nil {
    log.Fatal(err)
}
fmt.Println(temporary.ID, temporary.ExpiresAt)
```